An engineer building an internal research tool needs example code for starting a new agent conversation, listing existing ones, and removing an old one. The finished `solution/` app of Deal Desk, unmaintained workshop sample code in Anthropic's anthropics/cwc-workshops repository, shows these operations for the Claude Managed Agents API in two route files.

`app/api/sessions/route.ts` implements `sessions.list` and `sessions.create`. The create call there covers the agent, the environment, resources and the vault. `app/api/session/[id]/route.ts` implements `sessions.retrieve` and `sessions.delete`.

The paths are easy to confuse. Listing and creating live under the plural `sessions` folder, while retrieving and deleting live under the singular `session` folder with an `[id]` segment. She opens the first file to see how a session is set up and the second to see how one is fetched or removed.